A game studio generates dialogue for non-player characters with Claude Haiku 4.5 on Amazon Bedrock (bedrock-runtime). The lore notes attached to each prompt keep growing, and a developer wants to know the size of a prompt before it is submitted. The examples she has seen call `client.messages.count_tokens` in Anthropic's Python SDK, and she is unsure what applies on her platform.

What she needs is token counting, which estimates the input tokens in a message ahead of the request. On Amazon Bedrock (bedrock-runtime), it is provided through Amazon Bedrock's own `CountTokens` API, so that is the API her size check should call.

Model support matters too. On bedrock-runtime, token counting covers only Claude Opus 4.6, Claude Opus 4.5, Claude Sonnet 4.6 and Claude Haiku 4.5. Her model is among the four, so she can count each dialogue prompt and shorten the lore notes when needed.